**Omitted members in `configs` keep their defaults**

`configs`, the member-keyed settings object on Claude's browser use toolset entry, works as a list of overrides. Any member left out of it behaves according to its default, so there is no need to spell out the whole toolset. The entry below suits an executor (your application's code that performs the browser calls) that can read console output but has no low-level pointer or key-hold control. It names four members and leaves all others untouched.

```json
{
  "type": "browser_toolset_20260801",
  "configs": {
    "read_console": { "enabled": true },
    "left_mouse_down": { "enabled": false },
    "left_mouse_up": { "enabled": false },
    "hold_key": { "enabled": false }
  }
}
```